**Issuer URL** and **Token endpoint**, two fields in Claude Tag's **Connect an authorization server** dialog under **Federated agent access**, each accept at most 256 characters. A longer issuer value produces "The address is too long. Issuer URLs have at most 256 characters." beneath the field. Check that **Issuer URL** holds only the issuer identifier, for example `https://auth.example.com`, and not a longer value pasted by mistake.